The supported model list for Claude OpenTelemetry export, which sends spans for Claude API model requests and tool uses to an observability platform, reads as follows by family:

- **Opus:** `claude-opus-5-6`, `claude-opus-5-5`, `claude-opus-5`, `claude-opus-4-8`, `claude-opus-4-7`, `claude-opus-4-6`, `claude-opus-4-5-20251101`
- **Sonnet:** `claude-sonnet-5-6`, `claude-sonnet-5-5`, `claude-sonnet-5`, `claude-sonnet-4-6`
- **Haiku:** `claude-haiku-5-5`, `claude-haiku-4-5-20251001`
- **Fable:** `claude-fable-5-2`, `claude-fable-5-1`, `claude-fable-5`
- **Mythos:** `claude-mythos-5-2`, `claude-mythos-5-1`, `claude-mythos-5`, `claude-mythos-preview`